Migration planning for Opus workloads on the Claude API should include the date 2027-01-22, when one deprecated model retires. The suggested destination is `claude-opus-5-6` (Claude Opus 5.6). The model being retired is Claude Opus 4.5, so search the codebase for `claude-opus-4-5` and its full ID, `claude-opus-4-5-20251101`. Deployments on Amazon Bedrock or Claude Models on Google Cloud (Google managed) follow schedules that those platforms set themselves.